**How deeply mod code can nest**

A loop inside a block inside a function is an example of scopes nested in one another, and Claude Code allows a mod's code 2,000 such nested scopes at most. The count looks at scopes placed within other scopes, and it's taken file by file. The code under this rule is the hooks module, the JavaScript or TypeScript entry point whose path a mod lists under `modules` in `hooks/hooks.json`.